**I'm joining Safety Case Transcripts to our workspace table on the `wrkspc_` ID and getting zero matches. Also, where's the end user's ID?**

The join fails because the identifiers differ. A Transcript in Enterprise Frontier Safeguards (beta) is the JSON copy of one message in a Safety Case, the set of messages that Anthropic asks you to investigate. Its `workspace_uuid` field holds the workspace's UUID, not the ID that begins with `wrkspc_`. When the message names no workspace, the field is `null`.

For the user, look inside `request`. It includes the `metadata` parameter that you sent to the Messages API, and `user_id` is in there, at `request.metadata.user_id`. One exception applies: for a message from a Claude Managed Agents session, that field holds the session's ID instead.